A newsletter company froze its digest-writing agent on Friday after it produced bad output. On Monday an editor wants to bring it back for one manual test, without the nightly job firing and producing another digest.

The nightly job is a scheduled deployment, which starts sessions for an agent. On a self-hosted Claude Managed Agents server, a paused agent refuses new work, but its scheduled deployments begin starting sessions again once it is unpaused. Lifting the pause for a manual test therefore also reopens the door for the nightly run.

Before sending the request to `/v1/agents/{agent_id}/unpause`, the editor should go through the agent's scheduled deployments and pause or archive any that shouldn't run. Those requests go to `$ANTHROPIC_BASE_URL`, the company's own server, and not to `https://api.anthropic.com`.